Anthropic's CMEK coverage list for Claude Platform carries two cautions. First, a beta or research preview feature that the list doesn't name might not be covered by customer-managed encryption keys. Second, the list of features that CMEK turns off or changes is not exhaustive. Anthropic advises reviewing it with the team before setting up CMEK.